**`BetaMemoryTool20250818InsertCommand` (Claude Platform, beta Messages API)**

`BetaMemoryTool20250818InsertCommand` is the `insert` command of the memory tool in the beta Messages API. Its `path` string identifies the file where text should be inserted, and its `insert_text` string is the text to add. The `insert_line` number gives the line at which the text should be inserted; its minimum value is 1.

```json
{
  "command": "insert",
  "path": "notes/plan.txt",
  "insert_line": 3,
  "insert_text": "Check the figures."
}
```